For a Rust MCP (Model Context Protocol) server that exchanges messages through standard input and standard output, the `rmcp` SDK supplies a ready transport. Its name is `stdio`, and it sits in the `transport` module. Because stdout carries the JSON-RPC messages in this setup, logs should go to stderr or files. The MCP weather tutorial lists it inside its grouped import, shortened here:

```rust
use rmcp::{ServiceExt, transport::stdio};
```